**Q: Our gateway exposes a model under its own odd ID. Can I make it show up when I type `/model` in Claude Code without losing the normal choices?**

Yes. Put the ID in `ANTHROPIC_CUSTOM_MODEL_OPTION`, and Claude Code adds it as a custom entry in the `/model` picker. This makes a non-standard or gateway-specific model selectable, and the built-in aliases are not replaced.

To declare what that model supports, set `ANTHROPIC_CUSTOM_MODEL_OPTION_SUPPORTED_CAPABILITIES` to a comma-separated list of capabilities, for example `effort,thinking`. In this example, `my-gateway-model` stands in for your gateway's ID:

```json
{
  "env": {
    "ANTHROPIC_CUSTOM_MODEL_OPTION": "my-gateway-model",
    "ANTHROPIC_CUSTOM_MODEL_OPTION_SUPPORTED_CAPABILITIES": "effort,thinking"
  }
}
```